A platform engineer named Gareth is assembling a Claude Code plugin with helpers that review code, hunt for security flaws, validate input files and generate new content. Each needs an on-screen hue, and he would rather follow a convention than pick at random.

The agent-development skill in Anthropic's plugin-dev toolkit (repository anthropics/claude-plugins-official) gives guidelines for the `color` field, an agent's visual identifier in the UI. Blue or cyan is for analysis and review. Green is for success-oriented tasks. Yellow is for caution and validation. Red is for critical and security work. Magenta is for creative and generation tasks.

Under those guidelines, Gareth's reviewer gets `blue` or `cyan`, the security agent gets `red`, the validator gets `yellow` and the generator gets `magenta`. This also satisfies the skill's advice to choose distinct colors for different agents in the same plugin.